Silencing the type checker in Anthropic's Python SDK comes with conditions: the comment states which rule it suppresses, in the form `# pyright: ignore[reportX]`, the reason is obvious, and no pyright pragma covers a whole file. Loose types are limited too. A Protocol describes the shape that code accepts, `cast(Any, ...)`, `Any` and `object` are reserved for absolute necessity, and only a fully generic TypeVar such as `_T` goes without `bound=`. These are among the "Typing" style notes in anthropics/anthropic-sdk-python's CLAUDE.md.